**Hearing Claude Code replies and permission requests in VS Code**

A developer who relies on a screen reader in VS Code needs to be told when Claude replies, asks for permission, hits an error or changes status, and needs a way to jump between turns of the conversation. Live announcements cover those events, and headings for each turn provide the navigation. Both came with the transcript's screen reader support, which Claude Code 2.1.236 added for VS Code on August 19, 2026.